**`'timeout'` and `'read_timeout'` side by side on a streaming Guzzle client**

`'timeout'` and `'read_timeout'` are options of the Guzzle HTTP client, and they do separate jobs for `createStream()` in the Claude API PHP SDK. `'timeout'` limits only the wait for the response to begin, provided a per-request client has `'stream' => true`. `'read_timeout'` limits a stall in the middle of the stream. When it fires, the HTTP client raises the error, not the SDK.

```php
use GuzzleHttp\Client as GuzzleClient;

$requestOptions = [
    'streamingTransporter' => new GuzzleClient([
        'timeout' => 5.0,
        'stream' => true,
        'read_timeout' => 10,
    ]),
];
```